**Tool-result clearing and the `keep` window**

Tool-result clearing is a Claude API context management feature that replaces tool results older than the last `keep` tool uses with placeholders. The `keep` value sets how many of the most recent tool uses survive with their results intact. For an agent that reads files, any read falling outside that surviving window is no longer in context, although the record that the call happened remains.